**One shared Anthropic Python client, many conversations. How do I tag a request with a conversation ID for OpenTelemetry and keep my existing tracing settings?**

Call `with_options()`, which returns a copy of the client, and make the request on that copy:

```python
message = client.with_options(
    open_telemetry={**client.open_telemetry, "conversation_id": "conv_42"}
).messages.create(
    model="claude-opus-5-6",
    max_tokens=1024,
    messages=[{"role": "user", "content": "Summarize our chat so far."}],
)
```

The `**client.open_telemetry` part matters because `with_options()` replaces the whole `open_telemetry` option instead of adding to it. Starting from the client's current value carries over settings such as the tracer provider and content mode.

The SDK writes the ID to `gen_ai.conversation.id` and exports it in both content modes, so leave personal data and secrets out of it.